`/etc/cma-server/ca.pem` is the mount target for a first custom certificate authority on self-hosted Claude Managed Agents with Docker Compose, when `.env` doesn't set `SSL_CERT_FILE` yet. Save the certificate beside `docker-compose.yml` as `ca.pem` and run `chmod go+r ca.pem`. Uncomment the mount in `docker-compose.yml`, and add it to the `cma-server` service's own `volumes:` list if one exists. Set `SSL_CERT_FILE=/etc/cma-server/ca.pem` in `.env`, then restart. At each upgrade, copy `ca.pem` and redo the `docker-compose.yml` edits before starting the new stack.